**Surely the beta name sits beside `.model()` and `.maxTokens()`?**

*In the Claude Java SDK I set everything else about a batch request on `BatchCreateParams.Request.Params`, so I assumed betas go there as well.*

That builder is the wrong spot. `BatchCreateParams.Request.Params` carries one request's model, token limit, messages and tools. The beta name goes on the outer `BatchCreateParams` builder, the one that collects the requests through `.addRequest(...)`:

```java
BatchCreateParams params = BatchCreateParams.builder()
    .addBeta(betaName) // outer builder
    .addRequest(BatchCreateParams.Request.builder()
        .customId("invoice-42")
        .params(BatchCreateParams.Request.Params.builder()
            .model("claude-opus-5-6")
            .maxTokens(16000L)
            .addUserMessage("Summarize this invoice dispute")
            .build())
        .build())
    .build();
```

`betaName` stands for the beta you need. Import this `BatchCreateParams` from `com.anthropic.models.beta.messages.batches` and submit the Message Batch with `client.beta().messages().batches()`.